Kwame is reviewing a junior developer's pull request for an online tutoring service. The developer lifted a request path out of a sample workflow, and Kwame wants to know whether samples are the right place to take paths from.

In the partner-built Zoom plugin, part of Anthropic's anthropics/knowledge-work-plugins repository, the rest-api skill splits this job between two places. The Meetings reference file, `skills/rest-api/references/meetings.md`, is meant for endpoint discovery and inventory. The `../examples/` folder is for orchestration patterns, and the reference says not to treat it as the canonical source of path names.

The reference's methods and paths are generated from the official Zoom API Hub `paths` object. Kwame asks the developer to keep the workflow pattern from the example and to check every path against `meetings.md` before merging.